The video encoding job that Claude Code left running on Yuki's runner host finished two minutes ago, her cron job stopped touching the marker file, and the session is still there. She wonders whether something is stuck.

This is normal timing for `--hold-idle-file` on a Claude Code self-hosted runner (v2.1.311 or later; public beta on Team and Enterprise plans). The flag keeps an idle session while the host keeps touching a chosen file. The hold ends three minutes after the last `touch`. Within about a minute more, the runner's log shows `idle release no longer held`, and the runner releases the session. Yuki can expect the slot to free up roughly four minutes after the final touch.